**Changing project, region, credentials or pins later**

Settings chosen while connecting Claude Code to Claude Models on Google Cloud (Google managed) can be changed afterward. You might move to another Google Cloud project, switch region, use different credentials, or pin different models. Each of these changes is made in the wizard that handled the original Agent Platform (formerly Vertex AI) login, and the command that opens it again from inside Claude Code is `/setup-vertex`.